**How to set up the Agent SDK Workshop**

The Agent SDK Workshop, kept in the anthropics/agent-sdk-workshop repository, is a set of hands-on materials for building production agents with the Claude Agent SDK for Python. Participants don't write code. They flip switches, choose components from lists and write prompts, and the SDK handles the rest.

Before starting, make sure you have two things: Python 3.10 or later, which is needed because the SDK uses modern type syntax, and an Anthropic API key. Nothing else is required. All of the workshop's tools run on local mock data, so there are no external services to connect and no additional credentials to collect.

1. Clone the repository and change into its directory.

```bash
git clone <repo-url> agent-sdk-workshop
cd agent-sdk-workshop
```

2. Install the Python dependencies.

```bash
pip install -r requirements.txt
```

3. Copy the example environment file, then open `.env` and paste your key after `ANTHROPIC_API_KEY=`.

```bash
cp .env.example .env
```

4. Verify the setup. This command confirms the Python version, the API key and the SDK before you begin any exercise.

```bash
./workshop check
```

Windows users run the same step as `python workshop check`.

5. Start the first exercise, which is the guided demo agent.

```bash
./workshop demo
```

If something stops working later, return to step 4 first, since `./workshop check` catches most setup issues.